# How to create, populate and archive a workspace with the Anthropic Python SDK

These steps use `client.organization.workspaces` and its sub-resources. `client` is the SDK client, `workspace_id` is the ID of the workspace, and `params` stands for the keyword arguments of the particular method being called.

**1. Create the workspace.** This is a POST to /v1/organizations/workspaces and returns a `Workspace`.

```python
workspace = client.organization.workspaces.create(**params)
```

**2. Add a member.** The request is POST /v1/organizations/workspaces/{workspace_id}/members, and the result is a `WorkspaceMember`.

```python
member = client.organization.workspaces.members.add(workspace_id, **params)
```

**3. Add a service account.** POST /v1/organizations/workspaces/{workspace_id}/service_accounts returns a `ServiceAccountWorkspaceMember`.

```python
membership = client.organization.workspaces.service_accounts.add(workspace_id, **params)
```

The same type is used by `client.organization.service_accounts.workspaces`, which approaches membership from the service account with `list`, `add` and `remove`. For `retrieve` or `update` on a membership, stay on the workspace side.

**4. Check the result.** `members.list(workspace_id, **params)` returns `SyncPage[WorkspaceMember]`, and `service_accounts.list(workspace_id, **params)` returns `SyncPageCursor[ServiceAccountWorkspaceMember]`. Each is a GET on the path its `add` posts to.

**5. Maintain it.** `retrieve(workspace_id)` and `update(workspace_id, **params)` use GET and POST on /v1/organizations/workspaces/{workspace_id} and return a `Workspace`. `list(**params)` returns `SyncPage[Workspace]` from GET /v1/organizations/workspaces.

**6. Archive it.** The resource includes no `delete`. `archive` posts to /v1/organizations/workspaces/{workspace_id}/archive and returns the `Workspace`.

```python
workspace = client.organization.workspaces.archive(workspace_id)
```